**Questions and answers about PostVisit AI and its Code with Claude session**

**Who built the software, and how long did it take?**
A practicing cardiologist built it. The Code with Claude session on PostVisit AI, listed on claude.com, presents it as a working patient follow-up platform built in 7 days.

**Does the session conclude that a project built by a doctor makes engineers less important?**
No. The session argues the opposite: engineers matter more, not less. That position is the session's own claim.

**Did Claude only help to write the code?**
No. According to the session's description, the cardiologist used Claude "as both coding partner and embedded AI," so Claude helped with the coding and also served as the AI inside the tools.

**Which parts of clinical work do the tools address?**
They are clinical workflow tools for the pre-visit and post-visit stages.

**How much of the project does the session follow?**
It follows the full loop, from the clinical frustration at the start to the shipped software at the end.

**Which healthcare-specific subjects come up?**
The description names two: integration with EHR (electronic health record) systems, and HIPAA (the Health Insurance Portability and Accountability Act).